Drivers using a fleet company's route-briefing assistant complain that the morning briefing takes too long. The developer lists speed-up ideas for the Claude API integration and treats them all as tuning settings with no price attached.

Several of them add cost. On the Claude API, the latency levers that cost extra money are fast mode, pre-warming, a longer cache duration, keep-alives, hedged requests, concurrent subagents, a larger model and a higher effort level. Each is weighed the same way: today's cost per task, meaning the total spent to produce one briefing, is set beside what the lever would add, using its current published price. A limit of no extra cost applies to the total per task, so a paid lever can still be tried when paired with savings such as a smaller model or fewer output tokens. That pairing counts only if its measured total stays within the limit and quality holds.